Every month, the finance controller at an engineering company asks the Owner of the Claude organization to look something up in billing. The Owner is tired of relaying answers but doesn't want to make the controller an Owner.

Custom roles on the Claude Enterprise plan cover this. Besides features, a custom role can grant admin permissions, which open specific administrative areas such as billing, identity, or privacy without making the member an Owner. The Owner creates a role at Organization settings > Roles with the billing permission, assigns it to the controller's group, and sets her member role to "Custom."

If a deputy later needs everything an Owner can administer, there is one permission for that too: Owner access lets a custom role grant all of an Owner's admin permissions.